**Running a parameterized query on Redshift**

To send a value into a query without writing it into the SQL text, a caller marks the spot with a colon and the parameter name, then supplies the value separately:

```json
"Sql": "SELECT * FROM t WHERE id = :id",
"Parameters": [{"name": "id", "value": "42"}]
```

The request also carries the connection fields and a `StatementName`, whose maximum length is 500. Back comes a statement `Id`, plus `ClusterIdentifier` for a provisioned connection or `WorkgroupName` for a Serverless one, never both. The Amazon Redshift Data API action that works this way is `ExecuteStatement`, documented in the redshift plugin of Anthropic's claude-tag-plugins repository.